Claude Duet, Anthropic's research-preview agent powered by Opus 5.5, takes on some of the work of running a business. Anthropic gives three examples. Claude Duet can find unpaid invoices and draft the reminders for them, it can prepare payroll for the user to review, and it can get contracts ready to send.